New objects under **`slab/`** or **`safeguards-data/slab/`** normally show that a workspace's switch to a customer-owned Amazon S3 bucket has taken effect under Enterprise Frontier Safeguards (EFS, in beta). They don't show it when another workspace already sends data to that bucket; in that case, ask your Anthropic account team before you send real traffic. Also contact the account team if no new objects have appeared under either prefix 4 hours after you made the change.